**Q: Can I set up a channel in a Grid workspace that the Claude Tag API answers 404 for, or must the workspace be created first?**

You can go straight to the channel. In the Claude Tag API (beta, Claude Enterprise organizations only), a workspace that you own only through a Slack Enterprise Grid returns `404` until it's set up. That happens in three cases: filtering List Slack Workspaces by its Slack ID, listing its channels, and looking up a channel in it that isn't set up.

Set Up Slack Channel still works there, given Slack's own workspace and channel IDs. That request also sets the workspace up, with no settings, and from then on the API treats it like any other workspace.